A mixed-model team is a Claude Managed Agents (beta) multiagent roster whose members run on different Claude models. Every thread takes its model from its own agent's config, so the lead's choice does not carry over to the specialists. One engineering team puts the lead on `claude-opus-5-6` and runs both the concurrency reviewer and the test writer on `claude-sonnet-5-6`. A document pipeline can place its fast extractor on Claude Haiku 5.5 (`claude-haiku-5-5`). In the Python SDK, the choice is the `model` argument of each `client.beta.agents.create` call.